**Aliasing `httpx2` leaves client setup code untouched**

`import httpx2 as httpx` makes the name `httpx` inside a module refer to `httpx2`, the HTTP library of the `anthropic` Python SDK 1.x. Provided the module uses `httpx` for nothing except the SDK, swapping this in for `import httpx` is the entire edit, and every `httpx.` reference below it keeps its spelling.

```python
import httpx2 as httpx  # was: import httpx
from anthropic import Anthropic, DefaultHttpxClient

client = Anthropic(
    timeout=httpx.Timeout(60.0, connect=5.0),
    http_client=DefaultHttpxClient(proxy="http://proxy.example", transport=httpx.HTTPTransport(retries=1)),
)
```